An IT administrator at a manufacturer is asked to let twelve product teams see the security issues in their own code. She hesitates, because she doesn't want every developer able to spin up new scanning projects.

Claude Security's role-based access controls, new in Anthropic's October 21, 2026 release, separate those permissions. Admins decide who can view projects, who can triage findings, and who can create projects. An organization can therefore open Claude Security to more teams that own the code without giving everyone access to create projects. To begin, an admin enables Claude Security in the admin console and sets who on the team can access it. This version is available in public beta for Claude Enterprise customers.